When bars flip from vertical to horizontal, the values move from the y-axis to the x-axis, and the grid lines, formatted ticks and tooltip lookup have to follow. Anthropic's `/build-dashboard` skill (data plugin, knowledge-work-plugins) uses an `isHorizontal` flag for this: x shows a grid and `formatValue` ticks only when it is true, and y only when it is false. The tooltip picks the matching key of `context.parsed`. This logic is in `createBarChart`, the skill's Chart.js bar chart function.

```javascript
label: function(context) {
    return formatValue(context.parsed[isHorizontal ? 'x' : 'y'], options.format || 'number');
}
```